**What kinds of hosts can never be listed for the web tools in Claude Managed Agents, whichever list I use?**

`allowed_domains` and `blocked_domains` follow the same rules on `web_search` and `web_fetch`, and both refuse these:

- IP addresses of any form: IPv4, IPv6, bracketed, or numeric shorthand such as `127.1`.
- Single-label names, meaning a name with no dot, such as `intranet`.
- `localhost`.
- Hosts that end in `.localhost`, `.local`, `.internal`, `.localdomain` or `.invalid`.

So `printer.local` fails in a block list just as it does in an allow list. Where you had an IP address, give the site's domain name. Where you had a single label, give a full domain such as `example.co.uk`. A bad entry produces a 400 `invalid_request_error`.